A tutoring startup hosts its homework-hint service on a rented server that has no identity provider. The service calls the Claude API around the clock with a key that belongs to nobody in particular, and the team wants a credential with an owner.

The ownerless key is a legacy workspace key. Claude Platform recommends Workload Identity Federation for workloads with an identity provider and CLI sign-in for code on your own computer. This server is neither case, so the replacement is a personal key or a service account key.

A personal key acts as you, with your roles, and suits a tool that only you run. It stops working when you leave the organization or are removed from it. A service account key acts as a service account and doesn't stop working when one person leaves, which makes it the fit for the startup's shared, unattended hint service.